**Q: What should I grep for before upgrading to Claude Sonnet 5.6? The monorepo mixes Sonnet 4, 4.5, 4.6 and Haiku 4.5.**

In Messages API code written for Claude Sonnet 4.5, Claude Sonnet 4 or Claude Haiku 4.5, search for four things that return errors on Claude Sonnet 5.6:

1. Thinking budgets.
2. Sampling parameters: `temperature`, `top_p` and `top_k`.
3. Prefill, meaning `messages` ends with a prefilled assistant turn.
4. Forced tool use, meaning a tool choice of `any` or `tool`.

For Claude Sonnet 4.6 code, three settings start returning errors: thinking budgets, sampling parameters and forced tool use. Whatever the starting model, Claude Sonnet 5.6 requests should use a tool choice of `auto` or `none` and should not end with a prefilled assistant turn.